**`DATE`, `TIME` and `TIMESTAMP_*` bindings in the Snowflake SQL API v2**

The temporal binding types, which fill `?` placeholders with dates and times, expect epoch-based strings. Per the snowflake-api skill reference in Anthropic's claude-tag-plugins repository, `DATE` takes milliseconds since epoch. `TIME`, `TIMESTAMP_LTZ` and `TIMESTAMP_NTZ` take nanoseconds since epoch. `TIMESTAMP_TZ` adds an offset in minutes after a space:

```json
"bindings": { "1": {"type": "TIMESTAMP_TZ", "value": "<nanoseconds-since-epoch> <offset-minutes>"} }
```

A human-readable date or time literal should be bound with type `TEXT` instead, so that Snowflake auto-detects the format.